**How to Take Inventory of a Workspace's Memory Stores**

In Claude Managed Agents, a memory store (public beta) holds small text documents that persist between sessions. Stores are scoped to the workspace, so they can accumulate. This procedure sorts them.

1. **List the stores.** The `list` operation accepts `include_archived`, along with `created_at_gte` and `created_at_lte` for bounding creation time. Use the two time filters to review one period at a time, and `include_archived` to bring retired stores into view.

2. **Record the right IDs.** Stores begin with `memstore_`. A `mem_` ID is a memory inside one store, and a `memver_` ID is a version of one memory, so neither identifies a store.

3. **Inspect and correct.** Use `retrieve` to look at a store and `update` to fix it. Do this first, because an archived store can no longer be updated.

4. **Archive only when sure.** No unarchive operation exists. After `archive`, the store can't be attached to new sessions, and its memories can't be created or updated. Sessions that already have it attached keep the attachment, but the store rejects their new memory writes. Check for running sessions that still need to save something.

5. **Revisit archived stores.** Archiving leaves reading and cleanup open. Through the API you can still read an archived store's memories, delete them, redact past versions, or `delete` the entire store.